Anthropic runs the models on Claude Platform on AWS, yet invoices for the service come from AWS, which provides the commercial integration for billing and access. A customer who wants to manage the subscription or handle billing does so on the AWS side. The place for both tasks is AWS Marketplace, at aws.amazon.com/marketplace.